**Q: New to Claude Managed Agents here. I made a vault with my MCP credentials. How does a session find out about it, and am I limited to one?**

You pass the vault's ID when creating the session. A vault stores credentials for MCP (Model Context Protocol) server URLs, and in the Go SDK the `VaultIDs` field of `anthropic.BetaSessionNewParams` attaches it, next to `Agent` and `EnvironmentID`:

```go
session, err := client.Beta.Sessions.New(ctx, anthropic.BetaSessionNewParams{
    Agent:         anthropic.BetaSessionNewParamsAgentUnion{OfString: anthropic.String(agent.ID)},
    EnvironmentID: environment.ID,
    VaultIDs:      []string{vault.ID},
})
if err != nil {
    panic(err)
}
```

Here `agent`, `environment` and `vault` are objects created earlier through the same beta namespace. Because `VaultIDs` is a string slice, a session can attach a single vault or several.